**One alert that follows you between terminals**

Dana is a freelance web developer who hops between several terminal apps depending on the client project. She has been setting a kitchen timer whenever she hands Claude Code a long job, since some of her terminals stay silent when Claude is done.

The `preferredNotifChannel` setting in Claude Code chooses how notifications are delivered. Its `"terminal_bell"` value makes Claude Code send the bell character whatever the terminal or profile, so she no longer depends on each app's default. She adds this entry to `~/.claude/settings.json`:

```json
{
  "preferredNotifChannel": "terminal_bell"
}
```

Apple Terminal needs one more step before the bell can be heard. There she turns on **Audible bell** under **Settings > Profiles > Advanced**. The bell is sent when Claude finishes a task or pauses for a permission prompt and she appears to be away from the terminal.